# A conversation about a second EFS bucket and an old Terraform folder

Two engineers are adding an Amazon S3 bucket for customer-owned storage, which holds a workspace's Sealed Safety Data in their own AWS account under Enterprise Frontier Safeguards (EFS, in beta).

**Tomás:** Our first bucket already has a Terraform folder. Can I drop the new setup file from the Claude Console into it?

**Hana:** What are the first setup's roles called?

**Tomás:** They have fixed names, such as `anthropic-efs-ingest`. It passed **Test setup** in the Console.

**Hana:** Then leave that setup and its storage destination as they are. The file from the **Connect storage** dialog creates seven roles. Applying it in that folder deletes the fixed-name roles, which cuts off Anthropic's access.

**Tomás:** So the new bucket gets its own folder. The file's header mentions a region we didn't pick. Should I correct it?

**Hana:** Don't edit the file. Create everything in the region we entered in the dialog, whatever the header says. For a new bucket, run only the dialog's file, using the prefilled commands.

**Tomás:** What do I watch for?

**Hana:** Read the plan before typing `yes`, this time and on each later apply. If the first plan destroys anything, stop. Success ends with `Apply complete!` and outputs that include the bucket's name, its region, and the KMS key's ARN.

**Tomás:** Can I delete the folder afterward?

**Hana:** No. The file has no backend block, so the state lives there. Keep all of it, including `terraform.tfstate`, `.terraform/`, and `.terraform.lock.hcl`. Without the state, the next apply fails at the bucket until you restore it or run `terraform import` for the resources.